**Does the SDK come with the browser?**

*I installed the Anthropic TypeScript SDK expecting the browser toolset to launch a browser for me. What's my part and what's the SDK's?*

The browser is your part. With the beta browser and computer toolsets in the Python and TypeScript SDKs, you provide two things: the browser or desktop itself, and a driver, which is the component that operates it. The driver can come from a provider, or you can write it.

On the SDK's side, the tool runner can run the agentic loop for you. It is `client.beta.messages.toolRunner` in TypeScript and `client.beta.messages.tool_runner` in Python. The SDK also runs the checks you configure, passes approved calls to your driver, and builds each `tool_result` from the driver's return value.